For a university project, Lucía is writing a Model Context Protocol (MCP) server without any library. When a client asks which resources are available, her code sends back a bare array of files, and she suspects that the reply needs some wrapping.

It does. In the MCP 2026-07-28 schema, a server's successful response to a `resources/list` request is a `ListResourcesResultResponse`, a JSON-RPC message with three members:

```ts
interface ListResourcesResultResponse {
  jsonrpc: "2.0";
  id: RequestId;
  result: ListResourcesResult;
}
```

`jsonrpc` is the fixed string `"2.0"`, `id` is a `RequestId`, and `result` holds a `ListResourcesResult`, the object that contains the `resources` array alongside fields such as `resultType`, `ttlMs` and `cacheScope`. Lucía moves her array into `result.resources`, fills in those required fields, and adds the two outer members. This type describes only the successful reply.